**429 and 529 errors from a fallback model**

In server-side fallback (beta) on the Claude API, a refused request is retried on a fallback model. A 429 or 529 error from that fallback model never reaches the caller. The response is the refusal from the previous model instead. Errors later in the process behave differently: once the fallback model's attempt has started, a server error is returned to the caller, the same way it would be on a direct request.